**Worked Example: Asking Claude a Question from a C# Console Program**

*Task:* write a short C# program with the official Anthropic SDK for C# that asks Claude to suggest a name for a chess club, then prints the result.

Begin with the imports and the client. Three `using` directives cover this program, and `AnthropicClient` is created without constructor arguments:

```csharp
using System;
using Anthropic;
using Anthropic.Models.Messages;

AnthropicClient client = new();
```

The question comes from the user, so it is expressed as a `UserMessageParam`. Its constructor takes the text, just as `new UserMessageParam("Hello, Claude")` creates a greeting. The object then goes into the `Messages` list of `MessageCreateParams`, the type that describes the request.

Next, decide which model answers. That choice is made by assigning a value such as `Model.ClaudeOpus5_6` to the `Model` property of the same object:

```csharp
MessageCreateParams parameters = new()
{
    MaxTokens = 1024,
    Messages = [new UserMessageParam("Suggest a name for a chess club")],
    Model = Model.ClaudeOpus5_6,
};

var message = await client.Messages.Create(parameters);

Console.WriteLine(message);
```

Two edits adapt this program to other uses. To ask something else, change the string passed to `UserMessageParam`. To use another model, change the value assigned to `Model`. Both edits happen inside `MessageCreateParams`, while the namespaces and the line `AnthropicClient client = new();` stay as they are.